A general counsel receives a demand letter citing patent D712,345 and expects the usual element-by-element comparison against her company's product. The letter at the start of that number changes the approach.

The utility patent workflow of the infringement-triage skill, part of the ip-legal plugin in Anthropic's claude-for-legal repository, assumes the asserted patent is a utility patent, meaning its number has no `D`, `RE` or `PP` prefix. The skill checks the registration number first. A `D` prefix marks a design patent, and when that D-number branch applies, the skill tells Claude to stop before the utility workflow.

The reason is doctrinal. A design patent has a single claim defined by the drawings, so the skill calls charting a figure like a utility claim element list "wrong doctrine." Her matter gets the design patent triage instead, built around the ordinary-observer test.